# Code review: a trimmed prompt for Claude Haiku 5.5 in Python

A developer submitted this Messages API call after shortening its prompt to reduce latency.

```python
import anthropic

client = anthropic.Anthropic()

message = client.messages.create(
    model="claude-haiku-5-5",
    max_tokens=1024,
    output_config={"effort": "low"},
    messages=[{"role": "user", "content": "Feedback: [feedback text]"}],
)
print(next(block.text for block in message.content if block.type == "text"))
```

**Request settings: approved.** The call runs Claude Haiku 5.5 at `low` effort, the cheapest and fastest level of that model's main control for speed and cost. A `max_tokens` of 1024 leaves room for thinking.

**Response handling: approved.** The last line goes through `message.content` and prints the text of the first block whose `type` is `"text"`.

**Prompt: changes requested.** Trimming is a sound idea, since a response comes back faster when the model has fewer input tokens to process and fewer output tokens to generate. This edit removed the instruction along with the padding. Claude lacks context on the use case, and with unclear instructions it might not infer that a summary is wanted. The material to delete is redundant information and unnecessary detail, and the intent must remain clearly stated. This replacement is still short:

```python
messages=[
    {
        "role": "user",
        "content": "Summarize this customer feedback in 2 sentences: [feedback text]",
    }
]
```

The revised prompt names the task and also bounds the output. A sentence count is more effective than a word count, because language models count tokens instead of words.

**Before merging.** Try a few prompt variants on sample feedback, because settling the trade-off among clarity, quality and token count might take some experimentation.